A business student preparing an industry report recognizes several car-shopping and auction names and wonders whether one company stands behind them. Anthropic's customer case study on Cox Automotive, a company that uses Claude in Amazon Bedrock, lists its portfolio of brands as including Autotrader, Kelley Blue Book, Manheim, vAuto, Dealertrack, NextGear Capital, CentralDispatch and FleetNet America. The company tailors solutions for five groups: car shoppers, auto manufacturers, dealers, lenders and fleets. The case study says this work is fueled by the largest breadth of first-party data and fed by 2.3 billion online interactions a year. It also describes Cox Automotive as the world's largest automotive services and technology provider.